**`Federation.Rules.Workspaces.List` and `Add` (Anthropic Go SDK, beta)**

`client.Beta.Organization.Federation.Rules.Workspaces` manages the workspaces of a federation rule in the Anthropic Go SDK. Its beta `List` method takes a `federationRuleID`, calls GET /v1/organizations/federation_rules/{federation_rule_id}/workspaces, and returns `*pagination.PageCursor[anthropic.BetaFederationRuleWorkspace]`. Its beta `Add` method also takes the `federationRuleID`, calls POST on that path, and returns one `*anthropic.BetaFederationRuleWorkspace`. Each method has its own params struct.

```go
client.Beta.Organization.Federation.Rules.Workspaces.List(ctx context.Context, federationRuleID string, params anthropic.BetaOrganizationFederationRuleWorkspaceListParams) (*pagination.PageCursor[anthropic.BetaFederationRuleWorkspace], error)
client.Beta.Organization.Federation.Rules.Workspaces.Add(ctx context.Context, federationRuleID string, params anthropic.BetaOrganizationFederationRuleWorkspaceAddParams) (*anthropic.BetaFederationRuleWorkspace, error)
```